**Q: I thought Claude's organization Analytics API had a weekly time bucket, something like `"1w"`. Am I remembering that right?**

No, `"1w"` is not among the listed values. In the Claude platform's beta organization Analytics API, time bucket widths are defined by the `BetaAnalyticsTimeBucketWidth` type, which has three values:

```
BetaAnalyticsTimeBucketWidth = "1d" or "1h" or "1m"
```

Each value is a string made of the digit 1 and one lowercase letter. If you validate bucket widths in your own code, the set to check against is `"1d"`, `"1h"` and `"1m"`.